**Mixed upstreams: one private-CA cert, one the system bundle trusts. Must I choose?**

*Two `https://` routes in my MCP tunnel proxy, signed by different authorities. Is it `ca_file` or system CAs, one or the other?*

Set both. For `https://` upstream routes, the MCP tunnel proxy needs at least one of two fields, and they can be combined. `upstream.tls.ca_file` points to a CA bundle for validating upstream TLS and has no default value. `upstream.tls.include_system_cas` makes the proxy also trust the system CA bundle and defaults to `false`. In your case, put the private CA in `ca_file` and turn `include_system_cas` on. Leaving both at their defaults gives the proxy no trust anchor for the upstream certificate. MCP tunnels on Claude Platform are in research preview.